**Values and origins side by side in a channel read**

Auditing a Slack channel means seeing each value together with where it was set. The beta Claude Tag API, for Claude Enterprise organizations, returns both when `include_inherited` is `true`. Values sit under `settings`:

```json
"settings": {
  "enabled": false,
  "instructions": "Be brief.",
  "model": "claude-opus-5-6",
  "environment_id": null,
  "guest_policy": { "type": "restrict" },
  "reply_mode": null
}
```

A `sources` object repeats the same six keys and gives each one's origin. Slack's identifiers appear as `slack.workspace_id` and `slack.channel_id`, and `id` carries an `slch_` prefix. The object holding all of this has the type `slack_channel`.